**The mounted drive prompt in Claude Code**

The mounted drive prompt appears in Claude Code on macOS, Linux and WSL when a recursive `rm` targets one of the listed mounted drive paths, such as `/mnt/c` or `/Volumes/USB/build`. Its reason reads `Dangerous rm operation on mounted drive path: <path>`. The recursive flag isn't needed when the target ends in `/*`. Claude Code reads the following command as a removal of `/Volumes/USB/build`, so it gets the prompt:

```bash
rm /Volumes/USB/build/*
```